In a beauty retailer's marketing team, everyone already walks over to Priya's desk when an AI tool gives a strange answer. Her manager wonders whether the standard training is enough for someone like her, or whether she needs more.

Anthropic's Enterprise AI Transformation Guide for Retail treats people like Priya as a separate audience it calls power users and champions. For them it recommends deep technical training covering advanced features and prompt engineering techniques for retail use cases, prompt engineering being the craft of writing instructions for an AI model. The guide also expects these people to serve as resources for their colleagues. Her manager can enroll her in the deeper track and formally recognize the helping role she already plays.